A long token fits in a Claude Tag Bundle credential's header only if it's 8,192 bytes or smaller. That cap applies to each header's `value`, while each header's `name` can be up to 128 bytes. The headers sit in the `headers` field of a `bearer` credential's `auth` object, which must contain at least 1 entry and no more than 16. When a request to the Claude Tag API (beta, Claude Enterprise organizations only) falls outside these sizes, it gets a `400` with no error code.